One MCP gateway serves two agents in a furniture-assembly scheduling product on self-hosted Claude Managed Agents. The first sends its agent token, a short-lived signed JWT that names the agent, in `Authorization`. The second sends it in `Agent-Identity-Token`. The developer got one passing test and assumed that both paths were covered.

They weren't. `cma-server check-gateway`, which sends a gateway valid and invalid tokens, tests one header per run, and the default is `Authorization`. The other header needs its own run with `-agent-token-header`:

```bash
./cma-server check-gateway -config check-gateway.yaml -agent agent_011CYm1BLqPXpQRk5khsSXrs \
  -url https://mcp-gateway.example.com/tickets -agent-token-header
```

Here `check-gateway.yaml` is the command's own settings file, and `-agent` takes the ID of an agent that the gateway allows. The command sends no vault credential (a stored secret), so it always fails against a receiver that requires one to list tools. Test such a receiver in a session.